**Q: New to this channel. How can I tell which tools Claude Tag is hooked up to here?**

Ask Claude directly in the channel:

```
@Claude what can you access from this channel?
```

Claude replies with a list of the tools and data sources it can reach from there. It is worth asking in each channel you work in, because whoever sets up Claude Tag decides which tools each channel is connected to. If something you need is not on the list, ask whoever manages Claude Tag for the channel to connect it. A good next step is to pick one item from the list and have Claude fetch a real record from it.